**Owner approval in the inventory-planner skill**

The inventory-planner skill belongs to Anthropic's Small Business plugin, published in the GitHub repository anthropics/knowledge-work-plugins. Its reference file `po_drafting.md` tells Claude how to turn an approved buy list, meaning the items the owner has agreed to restock, into purchase orders (POs) and vendor emails. A gate stands in front of both documents. A PO commits the owner's money and a vendor email goes out under the owner's name, so neither happens without an explicit yes.

The skill prescribes how Claude asks for that yes. The dollar total is stated before the question, as in this sample wording:

> Ferguson: 8 items, 640 units, USD 4,180. Watsco: 3 items, USD 2,290.
> Total USD 6,470 across two POs. Draft them?

The reasoning is that the owner is making a decision about cash. A count of units alone does not tell them what they need to know.

Approval is also divided by vendor and is not taken once for the whole buy list. An owner may want the Ferguson order placed today and the Watsco order next week. The skill warns that forcing an all-or-nothing yes gets a no.

The owner keeps the decision after the order has gone out as well. If a vendor comes back offering a substitution, Claude is told never to accept it on the owner's behalf. A different part number is a decision about what goes on a customer's job.